**Order of calls when joining a Zoom Video SDK session on Windows**

Before a Windows app joins a Zoom Video SDK session, the object that handles the SDK's callbacks must already be attached. That object is called the delegate. In the samples reference shipped with the Zoom plugin for Claude, this is listed among the patterns common across samples, and it is stated as something to do always. Joining with `sdk->joinSession(context);` happens only after the registration line:

```cpp
sdk->addListener(new MyDelegate());
sdk->joinSession(context);
```

The reference titles this pattern Delegate Registration, and the method that performs it is `addListener`.